**Client-side fallback middleware: retry decision for a streamed refusal**

The client-side fallback middleware (beta) in the Claude SDKs decides whether to retry a streamed `stop_reason: "refusal"` from two inputs: whether the refusal carries a credit token, and whether output had started. Refusals have no token when the `betas` option is an empty list.

| Refusal | Python, Go, PHP | TypeScript, C#, Java, Ruby |
| --- | --- | --- |
| Token present | Retried | Retried |
| No token, before any output | Retried | Returned |
| No token, partway through | Returned | Returned |

Non-streaming calls differ: every refusal is retried, token or not.